**The code execution tool is required for Claude Skills**

`code_execution_20250825` is the type of the code execution tool that every Claude API request using Skills must include, per the October 2025 Claude Cookbook Skills introduction. It goes in the `tools` list under the name `code_execution`. A request that sends the `skills-2025-10-02` beta without it is rejected with `BadRequestError: Skills beta requires the code_execution tool to be included in the request.` The Python SDK example below uses the notebook's default model.

```python
response = client.beta.messages.create(
    model="claude-sonnet-4-6",
    tools=[{"type": "code_execution_20250825", "name": "code_execution"}],
    messages=[...],
    betas=["...", "skills-2025-10-02"],
)
```